**How do the pieces link up inside a Claude federation rule for AWS?**

*I have an issuer, a service account, and a workspace. What JSON ties my IAM role to them for Workload Identity Federation?*

A federation rule connects them. Here is one for a role called `inference-worker`:

```json
{
  "name": "prod-inference",
  "issuer_id": "fdis_...",
  "match": {
    "subject_prefix": "arn:aws:iam::123456789012:role/inference-worker",
    "audience": "https://api.anthropic.com"
  },
  "target": { "type": "service_account", "service_account_id": "svac_..." },
  "workspace_id": "wrkspc_...",
  "oauth_scope": "workspace:developer",
  "token_lifetime_seconds": 600
}
```

`issuer_id` names your AWS STS federation issuer. `match` checks the role ARN in the token's `sub` claim and the audience passed to `GetWebIdentityToken`. `target` names the Anthropic service account that the role maps to. This example also sets the workspace, the `workspace:developer` scope, and a 600-second token lifetime.